**Q: How many ways can an MCP client talk to a server? Mine will run on the same laptop as the AI app, and I want it fast.**

The Model Context Protocol (MCP) supports two transport mechanisms: stdio and Streamable HTTP. For a server on the same machine as the application, stdio is the one that fits. The stdio transport uses standard input/output streams for direct communication between local processes on one machine, which gives optimal performance with no network overhead. When Claude Desktop launches the MCP filesystem server, for example, that server runs locally over stdio. A local stdio server typically serves a single MCP client. Streamable HTTP, the other option, is the transport that enables communication with remote servers.